**Q: For the hands-on part of the 4D lesson, I figured I'd open the AI and keep going until the task was finished. Is that the idea?**

Not quite. The 4D Framework exercise in Claude Academy's AI Fluency for Builders course starts before you open AI. Pick one real, waiting task from your builder brief, the document you created in the preceding lesson. Then write down two things: which competencies apply (Delegation, Description, Discernment, Diligence, and most real tasks involve more than one), and what "good enough" looks like for this output.

After that, take one round with AI on the task. The aim of that round is a useful starting point rather than a finished product.